**The agent is upgraded, but the timed runs are not**

Suppose a weekly summary agent now has a new model, and sessions created from the updated agent use it. The weekly runs still use the previous agent version. On the first run after that version's model is retired, the run fails, and no further sessions are started. The resource responsible is the scheduled deployment in Claude Managed Agents (beta), and it has to be moved to the new agent version as a separate step.